Vendor-check, a skill in Anthropic's Legal Productivity Plugin, lists search targets for email, document storage and chat, each used only if connected. In email it looks for contract-related messages from the last 6 months, attachments holding an NDA (non-disclosure agreement) or other agreement, and negotiation threads. In document storage it looks for executed agreements, redlines, drafts and due diligence materials. In chat it looks for contract requests involving the vendor, legal questions about the vendor, and relevant team discussions from the last 3 months.